`ZoomVideoSDKBot` is the CMake project for the Zoom plugin's Video SDK Linux session-join example in anthropics/knowledge-work-plugins. Its `CMakeLists.txt` requires CMake 3.14 and the C++17 standard. GLib is located through PkgConfig as `glib-2.0`, and the executable links the SDK library `videosdk`, the GLib libraries and `pthread`.

```cmake
cmake_minimum_required(VERSION 3.14)
project(ZoomVideoSDKBot VERSION 1.0.0 LANGUAGES CXX)

set(CMAKE_CXX_STANDARD 17)
set(CMAKE_CXX_STANDARD_REQUIRED ON)

find_package(PkgConfig REQUIRED)
pkg_check_modules(GLIB REQUIRED glib-2.0)
```